The Nextflow plugin is a listing in the Claude marketplace, made by Seqera. Its description covers five kinds of work on Nextflow pipelines: building, migrating, testing, debugging and running them. It names three things that this work is done with, which are Nextflow Platform, Wave and nf-core. The listing carries the label "Anthropic verified" and appears at claude.com/marketplace/plugins/nextflow.